**How to check a Claude Platform workspace before attaching a CMEK key**

A customer-managed encryption key (CMEK) encrypts data stored on Claude Platform with your organization's own key. Attaching one has a prerequisite and changes some features, so work through these checks first.

1. **Confirm the retention setting.** You can attach a key only to a workspace with **Standard data retention** (30 days) or one that uses Enterprise Frontier Safeguards (beta). This rule determines how CMEK interacts with zero data retention (ZDR).

2. **Look for structured outputs on Claude Fable or Claude Mythos models.** In CMEK organizations, structured outputs are turned off for those models, and that includes `strict: true` on tools. Other models keep the feature, and the data it stores at rest is encrypted with your key.

3. **Tell Playground users what to expect.** In a workspace that uses your key, the Playground in the Claude Console turns off **History** and **Share**. New prompts and responses are not saved in the browser either.

4. **List every beta and research preview feature you use.** Compare the list against Anthropic's published CMEK coverage for Claude Platform. A beta or research preview feature that doesn't appear there might not be covered by CMEK.

5. **Review the changes as a team.** Anthropic's list of features that CMEK turns off or changes is not exhaustive, and your team should go through it before setup.